**The advisor's `caching` option: set it once**

`caching` is an option on the Claude API advisor tool (beta `advisor-tool-2026-03-01`), the server-side tool for consulting a second model. The recommended practice is to set it once and leave it unchanged for the conversation. Changing it edits `tools`, which invalidates the thinking blocks already in the history. Changing the advisor's `model` or removing the tool has the same effect, so those changes should be made only in new conversations.